"cache warm → retry → still stale, see idea B" is how a school timetabling agent closed its report. The vice principal reading it never saw an idea B.

In extended or agentic conversations, with many tool calls or a large working context, Claude Fable 5 can produce text that is hard to follow. The typical signs are dense arrow-chain shorthand, deep implementation detail, overly technical phrasing, and references to thinking the user never saw.

A communication-style addendum, a short block of writing rules added to the prompt, mitigates this. It does not forbid shorthand everywhere; it separates working notes from the closing report:

```text
Terse shorthand is fine between tool calls. Your final summary is different: it's for a reader who didn't see any of that.
```

The rest of the addendum asks for complete sentences, spelled-out terms, no arrow chains or invented labels, and the outcome first.